# Reference card: mid-conversation system messages and the Claude prompt cache

**Purpose.** A mid-conversation system message is a `{"role": "system"}` message appended to a running Claude Messages API conversation. It lets the tools and the top-level system prompt stay as originally sent, so the cached prefix keeps matching.

| Goal | What to send | Requirements | Cache effect |
| --- | --- | --- | --- |
| Add an instruction | The instruction as the message's text | A supported model | The cached prefix still matches |
| Add a tool | Its definition in a `tool_addition` block | A supported model, the `inline-tools-2026-09-15` beta header, a platform that accepts it | A miss remains possible in some cases |
| Change a tool's definition | The new definition in a `tool_addition` block | Same as adding a tool | Same as adding a tool |
| Any change on a model without the feature | A direct edit to the system prompt or tools | None of the above | Invalidated from the edited level on |

**Availability.** Claude Sonnet 5 does not offer mid-conversation system messages. For it, or for any other model without them, the first option is migrating to a model that supports them, and direct editing is the fallback. On models with preserved thinking, a direct edit can also lead to a 400 error when thinking blocks are sent back.

**Confirming the result.** Because `tool_addition` does not avoid every miss, inspect the next response. Look within `usage`, or in the `message_start` event when streaming:

- `cache_read_input_tokens` counts tokens retrieved from the cache for this request.
- `cache_creation_input_tokens` counts tokens written while creating a new entry.